**Q: Which charts in the initiating-coverage skill depend on the valuation work, and where in the workbook does each one look?**

Six charts in Task 4 (Chart Generation) of the initiating-coverage skill, in the equity-research plugin of anthropics/financial-services, come from the valuation tabs added in Task 3. DCF here means discounted cash flow.

- chart_28 DCF Sensitivity (mandatory): Sensitivity Analysis tab
- chart_29 DCF Waterfall: DCF tab, Enterprise Value components
- chart_30 Trading Comps Scatter: Comparable Companies tab
- chart_31 Peer Multiples: Comparable Companies tab
- chart_32 Valuation Football Field (mandatory): Valuation Summary tab
- chart_33 Price Target Scenarios: Valuation Summary tab

For chart_33 there is an alternative, since the workflow allows it to be calculated from scenarios instead of read from the Valuation Summary tab.